**Which citation type each document produces in the beta Claude Messages API**

Citing a PDF in a response from `POST /v1/messages` results in a `page_location` citation. A plain text document leads to `char_location` instead, and a content document leads to `content_block_location`. Web search results and search results have separate citation objects of their own, so client code may encounter five kinds in total. These entries appear in the `citations` array of a `text` content block (`BetaTextBlock`), a field that can also be null.